The current Claude tokenizer, which determines how text is counted in tokens, was introduced with Claude Opus 4.7. Under it, 1M tokens corresponds to roughly 555k words, or about 2.5M Unicode characters. Claude models that came before it fit more text in the same count, about 750k words per 1M tokens. These approximations help when estimating how much material fills a 1M-token context window such as the one on Claude Fable 5.